Anthropic's Claude in Microsoft Foundry page presents four use cases for Claude: coding, customer support, productivity and financial analysis. Under coding it cites complex engineering tasks, and under customer support it cites ticket triage and multi-step support workflows. Productivity covers work such as extracting information from business emails and documents. Financial analysis ranges from entry-level analysis to advanced predictive modeling. The page makes these claims about Claude in general and names no model version.